**`thinking` compared with `effort`**

In the Claude API, `thinking` governs one thing: whether Claude works through a problem in thinking blocks ahead of its answer. The reach of `effort` is wider, as it sets how much work goes into the entire response, including text, tool calls and any thinking that occurs. Since it touches every output token, `effort` operates equally when thinking is active and when it is not.